**Moving a Rust service to Amazon Bedrock, with Claude Opus 5.6 as the target. I see `bedrock` and `bedrock_mantle` under `anthropic::platforms`. Which one?**

For Claude Opus 5.6, use the `bedrock` module. Models available only on `bedrock-runtime`, Claude Opus 5.6 among them, need `bedrock` instead of `bedrock_mantle`. The crate's `src/platforms/bedrock/mod.rs` shows that client's setup.

Bedrock support in the Claude API Rust SDK starts with a Cargo feature:

```bash
cargo add anthropic --features bedrock
```

When the model you want isn't limited to `bedrock-runtime`, a `bedrock_mantle` client is built like this:

```rust
let client = anthropic::platforms::bedrock_mantle::ClientBuilder::from_env()
    .region("us-east-1")
    .build()?;
```

Starting from `from_env()` matters, because that constructor finds your default AWS credentials.